Viewing a pull request, commenting on it and leaving inline comments are the three abilities granted to Claude when it reviews a first-time contributor's work in the "Review PRs from External Contributors" example for Claude Code Action. They are allowed by the flag `--allowedTools "mcp__github_inline_comment__create_inline_comment,Bash(gh pr comment:*),Bash(gh pr view:*)"`, which the workflow supplies through the action's `claude_args` input. The example lives in the solutions guide of anthropics/claude-code-action and, unchanged, does not cover fork pull requests.